**Q: I run platform engineering, and a colleague suggested we self-host our Claude Code sessions. Before I say yes, who is this really meant for, and what would we be signing up for?**

According to Anthropic, self-hosting Claude Code sessions is for teams whose network, tooling, or compliance requirements call for it. The feature, called self-hosted environments, runs sessions on infrastructure your organization owns, inside your network, and entered public beta on Aug 6, 2026. The commitment is staffing: Anthropic says self-hosting needs a team to own setup and upkeep. Two checks follow from that. First, see whether one of those three kinds of requirement applies to you. Second, confirm that a team can take ownership. For most enterprises, Anthropic still recommends the hosted offering, which leaves nothing to run or maintain.